A language-tutoring chatbot rewrites its system prompt every turn with the learner's latest score. After the move to Claude Fable 5.2, conversations begin failing midway with a 400 error, and automatic retries never help. The message includes:

```text
Invalid `signature` in `thinking` block. The block is bound to a different conversation.
```

The cause is the prefix check, which Claude Fable 5.2 applies to each request to catch edits to earlier parts of a conversation. It fails when code changes `system`, `tools` or earlier messages mid-conversation and then sends thinking blocks back. Thinking that already follows the change is invalid, and a later request carrying it is rejected.

Resending the same body doesn't clear the error. The lasting fix is to stop making the edit. The error also offers two ways forward: remove the block, or set `thinking.block_binding.prefix_mismatch_behavior` to `"drop_block"` with the `thinking-binding-controls-2026-08-01` beta header.